Monitoring for an email drafting plugin shows nothing but successful calls, yet a few users report that they asked for a draft and never got one. The plugin's alerts fire only on failing HTTP status codes.

Those cases can be refusals. In the Claude Messages API, the stop reason `refusal` means that Claude declined to generate a response. Safety classifiers return it as a normal HTTP 200 response and not as an error, so a status-code check never catches it. The plugin has to look at `stop_reason`, as in this Python SDK call:

```python
client = anthropic.Anthropic()
response = client.messages.create(
    model="claude-opus-5-6",
    max_tokens=1024,
    messages=[{"role": "user", "content": draft_request}],
)

if response.stop_reason == "refusal":
    print("Claude was unable to process this request")
```

From that branch the plugin can ask the user to rephrase or modify the request. Requests that enable Resumable Messages (beta) follow that feature's own steps for `refusal`.